**Q: Scope for reading an account's Zoom Phone settings?**

The endpoint is List an account's Zoom Phone settings, and it has two granular OAuth scopes: `phone:read:list_account_settings:admin` and `phone:read:list_account_settings:master`. That pairing is given in `skills/oauth/references/granular-scopes.md`, the scope reference in the Zoom plugin in Anthropic's knowledge-work-plugins repository, where the endpoint sits in the Accounts table under Zoom Phone. The suffix is part of the scope in both cases. A bare `phone:read:list_account_settings` with no `:admin` or `:master` ending is not listed for this endpoint.